`type` fields and `error.details.error_code` in the Claude Tag API (beta, Claude Enterprise organizations only) might gain values at any time. The affected `type` fields belong to a guest policy, a reply mode, a setting's source, a Bundle target, a credential's authentication, and a domain entry's action. Client code should take an unrecognized value as a plain string and not fail on it. When the `error_code` is unknown, let the HTTP status decide how the response is handled.